Tomás owns a small engineering consultancy on a Claude Team plan. He has spent ten minutes searching the organization settings for a switch that gives his staff the add-ons a colleague described for Claude Cowork, and he assumes he has missed a page.

Those add-ons are plugins, and no such switch exists. On Team and Enterprise plans, plugins are included with Cowork and follow the same admin toggle, with no separate setting for plugin access within Cowork. That toggle is **Enable for your organization** under **Cowork** in **Organization settings > Cowork**, which an Owner or Primary Owner manages. If Cowork is on, plugins come with it. To influence which plugins his staff see and use, Tomás can create a plugin marketplace, which owners use to distribute curated plugins across the organization.